At a publishing house, Henrik has three editors read and mark every book blurb that Claude drafts during testing. It worked for twenty blurbs. The test set is growing to a thousand, and the editors have other jobs.

Henrik's process is what the Claude Cookbook recipe "Building evals" (March 3, 2024) calls human grading: a person looks at the model's answer, compares it to the golden answer (the reference for that question), and assigns a score. The recipe rates it the most capable method because it can be used on almost any task. It is also extremely slow and expensive, particularly for a large eval, so designs that require it should mostly be avoided.

Before scaling up, Henrik should check whether code-based grading, or model-based grading with a grader prompt for Claude, can take over the scoring.